# One Day or a Date Range: Comparing Claude API Analytics Endpoints

The organization analytics endpoints in the Claude API (part of the beta Organization endpoints) divide by time span. Some answer for a given day and others for a date range. Every path in the table is a `GET` under `/v1/organizations/analytics/`.

| Path | Returns | Span | Note |
|---|---|---|---|
| `summaries` | Organization-wide activity summaries | Date range | |
| `users` | Activity per user | Given day | Cursor-based pagination |
| `apps/chat/projects` | Activity per project | Given day | Cursor-based pagination |
| `projects` | Activity per project | Given day | Cursor-based pagination |
| `artifacts` | Artifact-creation activity | Given day | Broken out by MIME type |
| `usage` | Token usage | Date range | Broken out by dimension |
| `cost` | Cost in USD | Date range | Broken out by dimension |
| `usage_report` | Token usage over time | Date range | Legacy |
| `user_usage_report` | Token usage per user | Date range | Legacy |
| `cost_report` | Cost in USD over time | Date range | Legacy |
| `user_cost_report` | Cost in USD per user | Date range | Legacy |

The first two rows show the contrast directly: Get Activity Summaries looks at the whole organization across several dates, whereas List User Activity looks at individuals on a single day. Get Chat Project Usage (`apps/chat/projects`) and Get Project Usage (`projects`) are separate endpoints with identical descriptions. All six token and cost endpoints in the table span a date range, and only the two by-dimension ones, `usage` and `cost`, lack the Legacy label.